FDA-Clinical-Protocol-Template.md is an asset of the clinical-trial-protocol skill in Anthropic's GitHub repository anthropics/healthcare. It is a suggested format for Phase 2 and 3 clinical trials funded by the National Institutes of Health (NIH) and conducted under a Food and Drug Administration (FDA) Investigational New Drug (IND) or Investigational Device Exemption (IDE) application. Its closing parts include 10.1.12 Conflict of Interest Policy, 10.2 Additional Considerations, 10.3 Abbreviations, 10.4 Protocol Amendment History and 11 References.